# How to use privacy mode in Claude's Personal Finance on a phone

Privacy mode is a setting in Claude's Personal Finance beta that keeps balances out of view. These steps apply to iPhone and Android.

## Before starting

Check the device first. An Android phone needs Android 13 or later. An iPhone needs the latest version of the app. The feature also works on the web and on desktop, but the steps below are the ones for phones.

## Turn it on

1. Open Personal Finance.
2. Go to Settings.
3. Turn on Privacy mode.

The full path is Personal Finance > Settings > Privacy mode, and it is the same on iPhone and on Android.

## Show the balances again

While privacy mode is on, unlocking brings the balances back into view. The method depends on the phone:

- An iPhone user unlocks with Face ID or the passcode.
- An Android user unlocks with a fingerprint or the passcode.

The passcode is therefore an option on both kinds of phone, and the biometric choice is what differs between them.

## Know the limit

Privacy mode applies to balances only in the sense that matters here: it hides them, and it does not hide chats. A person who has turned the setting on should expect chats to stay visible on the screen even while the balances are concealed.